**Is fast mode a different model name?**

*First week with Claude. I want fast mode on `claude-opus-5-5` from C#. Do I append something like a suffix to the model ID?*

Leave the model ID as it is. Fast mode is switched on by a request property: set `Speed = Speed.Fast` on `MessageCreateParams`. The call goes through the ordinary, non-beta `client.Messages.Create`.

```csharp
var response = await client.Messages.Create(new MessageCreateParams {
    Model = "claude-opus-5-5", MaxTokens = 4096,
    Speed = Speed.Fast,
    Messages = [new UserMessageParam { Content = "Hello" }],
});
```

For this path, import `Anthropic.Models.Messages`. A `Speed` type and a `MessageCreateParams` type also exist in `Anthropic.Models.Beta.Messages`, and importing both namespaces makes those names ambiguous (error CS0104).